# Zoom Mail REST API Operations Compared

The Zoom Mail reference in the partner-built Zoom plugin for Claude (Anthropic's knowledge-work-plugins repository) lists five key endpoints for the Zoom Mail REST API. Four are POST requests on a named mailbox, and one is a GET on `me`.

| Method | Endpoint | Purpose |
|---|---|---|
| POST | `/emails/mailboxes/{email}/messages/send` | Send a message |
| POST | `/emails/mailboxes/{email}/messages` | Create or add a message to a mailbox |
| POST | `/emails/mailboxes/{email}/drafts` | Create a draft |
| POST | `/emails/mailboxes/{email}/labels` | Create a label |
| GET | `/emails/mailboxes/me/profile` | Get the mailbox profile |

**Sending versus drafting.** In the reference's examples these two calls differ only in their URL. Both carry an `Authorization: Bearer` access token and `Content-Type: application/json`, and both send a JSON object whose `raw` field holds the message. That message must be in RFC 2822 format and base64 encoded; the example builds `From: ...\nTo: ...\nSubject: ...\n\n{body}` and encodes it with `btoa()`. The draft call goes to `https://api.zoom.us/v2/emails/mailboxes/{mailbox}/drafts`.

**Reading the profile.** The profile example sends only the Bearer header, and the response includes an `email` field.

```javascript
const profile = await fetch(
  'https://api.zoom.us/v2/emails/mailboxes/me/profile',
  {
    headers: { 'Authorization': `Bearer ${accessToken}` }
  }
).then(r => r.json());

console.log('Email:', profile.email);
```

**Scopes.** Four OAuth scopes govern Zoom Mail access. Sending emails and creating drafts both fall under `mail:write`, while `mail:read` covers reading mailbox data. The admin counterparts are `mail:read:admin` for admin read access and `mail:write:admin` for admin write access.